**Where to read how a Claude cloud platform client is configured in Rust**

A developer who wants to reach Claude through a supported cloud platform from Rust needs two pieces of information: which Cargo feature to enable and how to construct the client. The SDK (beta) gives each platform a feature and a dedicated client inside `anthropic::platforms`; Amazon Bedrock, for instance, is enabled with `cargo add anthropic --features bedrock`. For the construction details, open the installed crate's source and read `src/platforms/<module>/mod.rs`, substituting the module for the platform in use.